**Decision guide: what Claude is told to do during a catalog refresh**

The catalog refresh is the bulk product rewrite in the `seo-ai-visibility` skill of Anthropic's Small Business plugin. Its instructions settle several situations in advance.

**Is the store connected through Shopify or Wix?** If so, changes apply directly. Wix qualifies because it exposes a full read/write site API, and both platforms get identical scoring, revenue ordering and batch gates, meaning the owner's approval of each batch.

**Is neither platform connected?** The work moves to a product CSV export, and the owner gets back a corrected CSV to import. Scoring and rewriting do not change.

**Is a product fact missing?** Dimensions, materials, compatibility, certifications and country of origin may come only from existing product data or from the owner. Inventing them is forbidden. Claude should phrase the copy around the gap and flag it, since a false compatibility claim leads to returns.

**Is the first write about to happen?** The originals must already be saved as a CSV of current values, always and without exception.

**Would a change affect price, inventory, variants or publish status?** It is out of scope and must not be made. The skill changes only the way products are described.

**Did a write error, or did a field come back different from what was sent?** Either event counts as a surprise, and the first one ends the run. Claude should report it and leave the remaining batches unapplied.

**Did a batch finish?** A report follows for that batch, naming the products that were applied, the ones that were skipped and the ones that failed.